**Beyond translating and editing, does the DeepL plugin give Claude any tools for glossaries, style rules, or supported languages?**

It does, and eight of the 14 tools on the DeepL plugin's Claude marketplace listing fall into these areas. Three are glossary tools: `list-glossaries`, `get-glossary-info`, and `get-glossary-dictionary-entries`. Another three cover style and instructions: `list-style-rules`, `get-style-rule`, and `get-custom-instruction`. The last two, `get-source-languages` and `get-target-languages`, are language lookup tools for a plugin that works across 100+ languages. Glossaries, style rules, and custom instructions are the organizational settings that the listing says are applied automatically, so that terminology and brand voice stay consistent in every language.